Ninety minutes into an outage, Rachel, a product director from another group, joins the incident channel and faces hundreds of messages. She needs the current picture without interrupting the people fixing it.

The `incident-sitrep` skill of Anthropic's claude-tag-oncall plugin posts a sitrep, short for situation report, in an incident channel while the incident is live. It is a short status update meant for late arrivals and people outside the team. It contains a two-sentence TL;DR, the impact, what changed since the last one, what's in progress and who has it, what's needed, the next update time, and one chart.

Rachel, or anyone present, can request one by typing "@Claude sitrep". She then knows who owns each piece of work and when to look again.